Routine schedules in Claude Code cloud sessions got a new default in the 2.1.283 release (September 25, 2026). New schedules were changed to default to a few minutes past the hour. The release also added a note explaining that routines set exactly on the hour can start several minutes late.